**Q: My loop over Managed Agents thread events on Amazon Bedrock waits for `next_page` to be an empty string, and it crashes on the last page. How do I detect the end?**

Test for the field being absent. In the response of the beta List Session Thread Events endpoint (`GET /anthropic/v1/sessions/{session_id}/threads/{thread_id}/events`), `next_page` is optional and is left out entirely once no results remain. Code that reads it unconditionally can fail on the final page for that reason.

When `next_page` is present, it is a cursor string that fits the pattern `^page_[A-Za-z0-9_-]+$`: the prefix `page_` followed by letters, digits, underscores or hyphens. Treat the value as opaque, send it as the `page` query parameter on your next request, and stop looping when a response has no `next_page` key.